**Q: I've never provisioned a server or configured a database, and I'd rather not learn. If I tell Claude what I want and use Caffeine, what do I actually end up with?**

You end up with a complete full-stack web app, hosted in one place. Caffeine, available as a connector in the Claude marketplace, is an AI app builder for on-demand app creation. You describe the software in plain language, and Claude and Caffeine build it and ship it for you. According to Caffeine's listing, there are no servers or databases for you to set up.